**One user message for multiple `tool_result` blocks**

`tool_result` blocks, which return tool output to the Claude API, should share a single user message when there are several of them. How they are laid out in the message history affects parallel tool use. Sending one result per turn is the likely reason for Claude making tool calls in sequence where parallel calls would be better, and combining the results into one message is the fix.